**Suppose a user says "install requests, write a script that fetches a joke from an API, and run it." What would my bash tool handler actually receive from Claude?**

A chain of commands spread across tool calls. With `bash_20250124`, which all current Claude models such as `claude-opus-5-6` accept, Claude can break one request into steps. In Anthropic's example of this task, the three inputs are:

```text
{"command": "pip install requests"}

{"command": "cat > fetch_joke.py << 'EOF'\nimport requests\nresponse = requests.get('https://official-joke-api.appspot.com/random_joke')\njoke = response.json()\nprint(f\"Setup: {joke['setup']}\")\nprint(f\"Punchline: {joke['punchline']}\")\nEOF"}

{"command": "python fetch_joke.py"}
```

The second is a heredoc, which writes the lines up to `EOF` into `fetch_joke.py`. Your application runs all three in the same persistent session, and since that session keeps its state between commands, the file is in place when the third command looks for it.